**Chat retention versus project retention on Claude Enterprise: which wins?**

*Q: I'm an Owner on our Claude Enterprise plan and I'm planning different retention lengths for chats and for projects. When the two settings conflict, I figured the chat setting governs anything that is a chat. Correct?*

A: It works the other way. On a Claude Enterprise plan, the custom data retention periods you set for projects supersede your custom retention periods for any chats. The project setting takes precedence, so don't rely on the chat period alone to predict how long a conversation in a project will last. Keep in mind too that when a project reaches the end of its period, the chats and artifacts within it are deleted along with it, permanently.